**A control's `section`**

`section` names the group that a control belongs to in the Claude Compliance API's security posture response (`GET /v1/compliance/organizations/{organization_id}/security_posture`). It has ten values: `capabilities`, `chats_desktop_mdm`, `claude_code_admin_console`, `claude_code_managed_settings`, `connectors_integrations`, `cowork_admin_console`, `cowork_desktop_mdm`, `data_privacy`, `healthy_adoption` and `identity_access`. More values can be added later, and a client should treat one that it does not recognize as a section of its own.